**Q: Am I right that Zoom's live RTMS transcript events tell you who is speaking, along with the words?**

A: Yes. In the RTMS example from the partner-built Zoom plugin's AI Companion Integration guide (anthropics/knowledge-work-plugins), each `transcript` event carries `data.speakerName` for the speaker and `data.text` for the words. RTMS is the SDK for live transcript streaming, and it requires Zoom's approval. Here `client` is an `RTMSClient` from `@zoom/rtms`. It first joins the meeting with a meeting UUID, a stream ID and the server URL `wss://rtms.zoom.us`:

```javascript
await client.joinMeeting({
  meetingUuid: meetingUUID,
  streamId: streamId,
  serverUrl: "wss://rtms.zoom.us"
});

client.on('transcript', (data) => {
  console.log(`[${data.speakerName}]: ${data.text}`);
});
```

The example's comments suggest three uses for the stream: sending it to AI for sentiment analysis, displaying live captions, and logging for compliance.